An architecture studio works closely with a few freelance engineers, and its staff can mark such outsiders as people they trust in calls with Claude. The office manager keeps a handwritten note of when that option was switched on or off, and the note has gaps.

The record she wants is in the Claude Compliance API. Claude Meetings calls these people trusted guests: people from outside the organization whom a member trusts. When the setting that allows them changes, `GET /v1/compliance/activities` shows a `ClaudeOrganizationSettingsUpdated` activity whose `updates` array contains an object of type `claude_meetings_trusted_guests_enabled`.

That object's `previous_value` and `current_value` show the state before and after. Both are optional, and each is a boolean or null. Collecting these entries with the activity's `created_at`, where present, rebuilds the timeline.